The On-Call Kit's deploy-rollout triage reference gives a rule for any "A stopped talking to B" symptom, a category that includes webhooks, notifications and callbacks. The investigator reads B's access log for A's calls before forming theories about A, filtering the receiver's log to the sender's path. The reasoning is that no entries at all is a different incident than entries with errors. According to the reference, the single most common finding is a 403 whose identity surprised everyone.